**What the advisor tool does when a coordinator calls it**

The advisor tool in Claude Managed Agents (beta) is how a coordinator, the agent that directs a team of specialists, consults the model named by the `{"type": "advisor", "model": ...}` entry in its `multiagent` roster. On a call, the platform shows the advisor model the conversation so far, and the resulting guidance returns into the coordinator's current turn. The Claude Cookbook's sales-proposal example (May 3, 2026), with `claude-opus-5` as its default advisor, used the call to sanity-check the chosen case studies and the pricing framing ahead of writing the proposal.